Claude Science isn't covered by a Business Associate Agreement (BAA), but where it's available, an Owner of a HIPAA organization can still turn on this beta feature at the organization's own risk. The prerequisites come first: the unified HIPAA configuration, **Cloud code execution and file creation**, **Chat and Cowork unified**, and a check that **Skills** is on. The Owner then selects **Set up** in **Organization settings > Claude Science**, accepts the notice, and chooses who gets access. Protected health information must be kept out of Claude Science.